A solo founder wants to hand Claude Code a billing feature and step away. She does not want work to halt at the first surprise, and she does not want silent improvisation either. Thariq Shihipar of Anthropic gives an example prompt for this in "A field guide to Claude Fable 5: Finding your unknowns," dated July 6, 2026:

```
Keep an implementation-notes.md file. If you hit an edge case that forces you to deviate from the plan, pick the conservative option, log it under 'Deviations', and keep going.
```

The condition is an edge case that forces a departure from the plan. Three instructions then apply: choose the conservative option, record it under the heading "Deviations," and continue. Shihipar uses such a temporary notes file because unconsidered issues remain after any amount of planning, and a log of decisions helps with the next attempt.